When a Claude API request made from Python runs past its timeout, the Anthropic Python SDK retries it as many times as `max_retries` allows. Code that needs to react to a timeout, for example by printing a message, catches the exception that the SDK raises for this case. Its name is `anthropic.APITimeoutError`.

```python
import anthropic

client = anthropic.Anthropic()
try:
    client.with_options(timeout=5.0, max_retries=5).messages.create(
        model="claude-opus-5-6",
        max_tokens=1024,
        messages=[{"role": "user", "content": "Hello"}],
    )
except anthropic.APITimeoutError:
    print("Timed out")
```